**Decision guide: use a template, involve counsel or write a new one**

This guide applies to the `/legal-response` skill in the Legal Productivity Plugin, part of Anthropic's knowledge-work-plugins repository on GitHub. The skill drafts replies from templates and does not provide legal advice.

**Does the inquiry concern cookies or tracking, the privacy policy, data sharing practices, children's data or cross-border transfers?** Those five topics are the sub-categories of the privacy inquiry category.

**Is it a subpoena or other legal process?** The skill has sub-categories for acknowledging receipt, sending an objection letter, requesting an extension and supplying a compliance cover letter. Treat any such template as a framework to start from and never as the final response, because these replies almost always need individualized review by counsel.

**Does a configured template fit?** Templates should be organized by category in the team's local settings. Two of a template's eight parts answer the question directly: the use case says when it is appropriate, and the escalation triggers say when it should not be used. The remaining six are the category, the template name, the required variables, the template body, the follow-up actions and the last reviewed date, which shows when accuracy was last verified.

**Is there no template at all?** Claude says so, offers to help create one and provides a reasonable default structure. Under the skill's Template Creation Guide, creation starts with the use case: the inquiry type, how often it arises, the usual audience and the usual level of urgency. Next come the required elements, found by asking what every response has to contain, what regulatory requirements apply and what organizational policies govern the response.